Arturo is the only IT person at a video production studio. He plans to walk from desk to desk and look for a switch in Claude Desktop that adds the studio's security agent to Claude Cowork's sandbox, and he hopes one universal set of steps exists.

Setting up an endpoint detection and response (EDR) sensor in the Claude Cowork virtual machine, a beta integration for Team and Enterprise plans, requires device management. For the editors' Macs, Arturo needs an MDM (mobile device management) tool. For the Windows PCs, he needs a way to set registry policy, such as Group Policy or Intune.

The remaining steps depend on his supplier. Each EDR vendor provides its own files and instructions, so once device management is in place, Arturo follows his vendor's setup guidance. The vendor must be on Claude Desktop's approved list for the package to install.